**The Owkin connector for Claude**

The Owkin connector gives Claude access to Pathology Explorer, an AI agent built by Owkin. Pathology Explorer takes H&E pathology slides from the TCGA database and transforms them into granular insights that can be queried. The intended uses are drug discovery and development and clinical research, and the integration is for Research Use Only. The Owkin integration depends on Claude's ability to use remote connectors.